A turn on Claude Platform can end up with more web fetches than the configured cap if it was resumed with a resumption token. Such tokens belong to Resumable Messages, which are in beta. The cap in question is `max_uses`, the web fetch tool parameter that restricts how many times Claude fetches a webpage or PDF within a turn.